**Q: So the tax section of the estate brief is only background on filed returns, not a tax plan. Is that accurate?**

Yes, on both counts. The look-back report used by the estate-and-tax-brief skill in Anthropic's Claude for Financial Advisors plugin, which shows a filed year's actual tax figures, covers filed tax returns only. It does not exist for a trust, a will or any other estate document, so the skill tells Claude not to ask for one against those. The tax section's job is kept narrow: it is context the advisor brings into the estate conversation about what the household's tax picture actually looked like. It is not a tax plan or a recommendation, and tax strategy is out of scope for the skill.